**One `thinking` setting per assistant turn**

`thinking`, the Claude API request field that configures Claude's reasoning, holds one setting for a full assistant turn, and a tool loop is one turn no matter how many requests it uses. Change it only after the turn finishes. A change made between a tool call and its result raises no error. Instead, the API handles that request with thinking off and may strip thinking blocks that would make the turn invalid. Cached messages miss as well. The way to verify that Claude thought is to check the response for `thinking` blocks.